**Turning effort all the way up made the long request slower**

A team sets `max` effort on Claude Fable 5.1 for rewriting a lengthy product manual, then sees delays and a jump in output tokens. The probable cause is duplication: at `xhigh` and especially `max`, much of the manual may be drafted during thinking and written out again in the reply. Unless the team has measured better quality at those levels, the simplest move is back to `high`, the recommended starting effort.